Amara maintains an online bookshop's website. In a normal week she needs to see what is running, inspect one item closely, roll out a configuration file, remove leftovers and read the output of a misbehaving service. She would like one consistent set of tools for those jobs.

The Kubernetes MCP Server, a Claude marketplace plugin that connects to a Kubernetes cluster, offers what its listing calls a "Unified kubectl API for managing resources". Each of Amara's chores maps to a tool:

- `kubectl_get` gets or lists resources.
- `kubectl_describe` describes resources.
- `kubectl_create` creates resources.
- `kubectl_apply` applies YAML manifests.
- `kubectl_delete` deletes resources.
- `kubectl_logs` gets logs.

Both getting and listing go through `kubectl_get`. For her configuration file, written as a YAML manifest, the matching tool is `kubectl_apply`, and for the misbehaving service it is `kubectl_logs`.